The owner of a small bakery has collected a few fragments of generated code for an ordering app and cannot see how they become a product. He still needs somewhere to store orders, a way to take money, and a route onto his customers' phones.

Scope is what separates Anything's AI agent from simpler code-generation tools, according to Anthropic's case study on the startup. The agent, built on Claude and the Claude Agent SDK (Anthropic's collection of tools for building agents on top of Claude Code), handles entire product-building workflows end to end rather than producing isolated snippets.

The full build that Anything's agent covers includes databases, backend logic, mobile deployment, App Store submission and payments. Those are the pieces the baker is missing, and the agent treats them as part of one job.